To resume a half-finished move from subagents toward one agent loop, Claude looks in the repo for a plan left by earlier work. If one is there, it continues from the earliest unticked box in the status list and after that from the earliest unticked worklist item; if not, it begins with the audit, which is step 0. This rule comes from the single-agent-loop skill in Anthropic's GitHub repository anthropics/single-agent-loop-kit, and the plan it checks for is `single-loop/PLAN.md`.